Amara is preparing a live workshop and wants attendees to watch Claude Sonnet 5.5 work through a problem. In rehearsal her simple sample questions sometimes come back as a bare answer with no reasoning to show.

Claude Sonnet 5.5's extended thinking is adaptive, so the model may skip thinking, most likely on easy prompts and at lower effort. The Claude Cookbook extended thinking notebook gets thinking blocks reliably by pairing a small constraint-satisfaction puzzle with `"xhigh"` effort. Amara can reuse that pairing in the Anthropic Python SDK, with `"display": "summarized"` so that the thinking text is not empty:

```python
response = client.messages.create(
    model="claude-sonnet-5-5",
    max_tokens=16000,
    thinking={"type": "adaptive", "display": "summarized"},
    output_config={"effort": "xhigh"},
    messages=[
        {
            "role": "user",
            "content": "Five talks (A, B, C, D, E) must be scheduled in five consecutive slots. Constraints: A comes before C; B is not adjacent to D; E is neither first nor last; C is immediately before or after E; D comes before A. List every valid ordering and explain how you know there are no others.",
        }
    ],
)
```